Support engineer Hye-jin received a ticket from a law-firm receptionist whose booking app could not open a partner's meetings. The app's log showed this response from the Zoom API:

```json
{
  "code": 403,
  "message": "authenticated user has not permitted access to the targeted resource"
}
```

The API Architecture guide in the Zoom plugin's rest-api skill identifies this as the error returned when shared access has not been granted. Shared access permissions are what a user must authorize when an app reaches their resources but was installed by someone else. The resolution is to direct the user to enable shared access permissions in their Zoom settings. The guide links a Zoom Help Center article with the user-facing instructions, which Hye-jin can pass along in her reply to the ticket.